**Q: We keep a table of which Claude models and cloud platforms need a beta header for fine-grained tool streaming. What should the rows say?**

You can retire the table. On February 5, 2026, Anthropic removed the beta header requirement for fine-grained tool streaming on every model and every platform, so there are no per-model or per-platform rows left to track for that header. Be careful not to extend that conclusion to other features, because graduations from beta were not always so broad. Structured outputs, for example, left beta on the Claude API on January 29, 2026 but stayed in beta on Amazon Bedrock and Microsoft Foundry at that time.